**The new client is swapped in and it compiles. Safe to point production at Google managed Claude now?**

Not quite yet. A move from Claude Models on Google Cloud (Anthropic managed) to Claude Models on Google Cloud (Google managed) has several checks beyond the client:

1. Confirm access. The project must be able to use Agent Platform, and the calling identity needs Google Cloud credentials and an IAM role with `aiplatform.endpoints.predict`.
2. Make sure your code uses no unsupported features, such as the Message Batches API, the Files API, or the `fallbacks` parameter.
3. Send a test request to verify the setup, then run your own code.

Before production traffic moves, read about the rate limits and quotas, which Google Cloud manages for this offering.